**A test configuration for the workflows shutoff**

The multiagent configuration below asks for an agent of type `multiagent_20261001` with workflows enabled:

```json
{ "type": "multiagent_20261001", "workflows": { "type": "enabled" } }
```

It serves as a check on a self-hosted Claude Managed Agents server. Try to create an agent with it after turning off dynamic workflows (beta). When the feature is off, the server returns a `400` error that includes `this server runs no workflows`.